While testing on a freshly updated laptop, a desktop administrator at a university sees Claude Desktop checking `releases.claude.com` for new versions, although he never switched on any setting for that. He wonders whether he can skip the setting for the whole campus, where some lab machines run older builds.

His MDM (device management) profile explains the test result. When an MDM profile sets `bootstrapUrl` to a `config.claude.com` URL and leaves `bootstrapEnabled` on, Claude Desktop reads the update feed from `releases.claude.com` whatever `updateViaUpdatesHost` says.

He should set `updateViaUpdatesHost` to `true` anyway. An older version of the app reads the feed from `releases.claude.com` only when that key is on, so the lab machines depend on it. The key is a boolean that defaults to `false` and exists from version 1.26832.0. In either case the installer still comes from `downloads.claude.ai`, which has to remain reachable.